Zoom Whiteboard for Claude is described in its Claude marketplace listing as a way to streamline a workflow. The listing says the plugin does this by "turning Claude's insights and diagrams into visual whiteboards in Zoom," and it claims that the result keeps a team "aligned and productive." These benefits are the listing's own description of the plugin, which creates and manages Zoom whiteboards from Claude.